**Q: My agent hands small jobs off to helper agents, lots of them. Should the helpers run on a big model like the main agent does?**

For those subagent tasks, consider Claude Haiku 5.5 first. It is the Claude model to start with when you need the lowest latency and price, and subagent work is one of its example use cases.

The same starting point applies to three other kinds of workload: real-time applications, high-volume intelligent processing, and cost-sensitive deployments that still need strong reasoning. Treat Haiku 5.5 as the first candidate to test. Run it on your helpers' real prompts and data, check whether it meets your requirements, and upgrade only if you find a specific capability gap.